**The Bedrock mode lookup can't find one of our Claude models. That means ZDR is ruled out for it, correct?**

Not necessarily. The lookup, which AWS's data retention guide titles "Check a model's effective mode and allowed modes", is available only on the `bedrock-mantle` endpoint. Amazon Bedrock might offer the missing model on `bedrock-runtime` alone, which would explain the empty result.

While setting up zero data retention (ZDR) for end customers, you verify such a model later. Once the account's retention mode is `none`, send the model a test request. An answer means the account can use it with ZDR, and a `ValidationException` about the retention mode means you restore the earlier mode and contact your Anthropic account team. Leave the mode unchanged if the account or project serves Claude Fable.